**Consistent answers across conversations**

For answers about business data to agree from one conversation to the next, a rule such as what counts as revenue has to be applied the same way each time. A user can teach Claude rules of this kind and Claude will remember them, according to one Claude marketplace listing. That listing describes the Millentic connector, and the claim concerns Claude when it is working through that connector.